**Effects of applying the local-mode HIPAA configuration**

The HIPAA configuration for Claude Code (local mode) and Cowork (local mode), once applied by the Primary Owner of a HIPAA-enabled Claude Enterprise organization, brings both under the Business Associate Agreement (BAA). Local mode means Claude Code in the terminal and in the Code tab of Claude Desktop, and Cowork in Claude Desktop. After it is applied, cloud features such as Claude Code cloud sessions, Claude Code Remote Control, and Cowork in the cloud aren't available. The Primary Owner can't remove the configuration, which is currently offered only to organizations with an Anthropic account team.